**Does Office record anything when an add-in hogs the processor or throws errors? We're chasing slowdowns with Claude for M365.**

Yes, in the Office Telemetry Log on Windows. Microsoft Learn lists two add-in events in that log that matter for this kind of investigation: "Add-in used too much CPU" and "Add-in encountered runtime error". Look for either one around the time your users reported that Office slowed down or stopped responding with Claude for M365. One condition applies: the log records events only after the `EnableLogging` policy is turned on, so it holds nothing for problems that happened before that. Once the policy is on, the data is in `%LOCALAPPDATA%\Microsoft\Office\16.0\Telemetry`.